**Diagnosing why a telemetry destination was turned off**

An endpoint that replies with an HTTP redirect gets its telemetry destination disabled with the reason `"redirect"`. Deliveries that keep failing for longer than Anthropic allows produce `"sustained_failure"`, and when such prolonged failure comes with a hostname that does not resolve to a public address, the reason is `"invalid_address"`. A fourth value is `"unspecified"`. Anthropic's Compliance API reports the reason through `GET /v1/compliance/activities`, in the `trigger` field of the `platform_telemetry_destination_auto_disabled` activity.